**We're about to deploy a new system prompt and tool list. I assumed only new chats would notice. What happens to sessions in progress?**

They notice too. On Claude models with preserved thinking, such as Claude Opus 5.5, thinking depends on the content sent before it, so a release that alters your system prompt or tools counts as a change inside running conversations. Even the fix that makes your code append-only can be such a change.

Give the updated `system` and `tools` to new conversations. For each running one, keep sending the Claude API the `system` and `tools` from its last successful request. Its newest thinking was produced after that version, so rolling back to an older version would invalidate that thinking. Safety-related removals and instruction changes should still reach running conversations, through appended messages.